Archiving a session thread on Claude Platform on AWS remains allowed under an IAM policy that denies `aws-external-anthropic:Archive*`. In the same way, denying `Create*` does not prevent sending events or adding session resources, and denying `Delete*` does not prevent deleting those resources. None of these operations maps to `CreateSession`, `DeleteSession` or `ArchiveSession`. Writes to an existing session's events, resources or threads, along with `POST /v1/sessions/{id}`, all fall under `UpdateSession`.